Tools is the Inspector tab that summarizes tool activity in a Claude Managed Agents (beta) session. Inside this side panel of the Claude Console session viewer, it names the tools that the session's agents are configured with and reports call counts, failures, and median duration. Select a tool to list its calls, then jump from one of them to its place in the transcript. Developers and Admins are the only roles with viewer access.